**`BetaManagedAgentsSessionUpdatedEvent`**

The session updated event, `BetaManagedAgentsSessionUpdatedEvent`, belongs to the Managed Agents (beta) session event stream in the Claude API. It is emitted when an UpdateSession request changed at least one field of the session. The event carries only the fields that changed, so a field that is absent from it was not part of the update. The new configuration takes effect from the next turn.